**Class not found: `OpenTelemetry\SDK\Globals`**

*Setting up tracing for the Anthropic PHP SDK. I prefixed every import with `OpenTelemetry\SDK`, and `Globals` won't resolve. Same for `TraceContextPropagator`.*

Those two belong to the `API` side. `Globals` is in `OpenTelemetry\API`, and `TraceContextPropagator` is in `OpenTelemetry\API\Trace\Propagation`. The other four tracing classes, `Sdk`, `TracerProvider`, `SimpleSpanProcessor` and `ConsoleSpanExporterFactory`, do live under `OpenTelemetry\SDK`, at different depths:

```php
use OpenTelemetry\API\Globals;
use OpenTelemetry\API\Trace\Propagation\TraceContextPropagator;
use OpenTelemetry\SDK\Sdk;
use OpenTelemetry\SDK\Trace\SpanExporter\ConsoleSpanExporterFactory;
use OpenTelemetry\SDK\Trace\SpanProcessor\SimpleSpanProcessor;
use OpenTelemetry\SDK\Trace\TracerProvider;
```

`Sdk` sits directly under `OpenTelemetry\SDK`, `TracerProvider` under `Trace`, and the processor and exporter factory one level further down, in `SpanProcessor` and `SpanExporter`. The Claude client itself is imported separately with `use Anthropic\Client;`.